The ticket says only "use Claude via AWS" for a ski resort's lift-pass help bot. The developer who picks it up finds three differently named guides and cannot tell how many products they describe.

AWS offers Claude in two ways. Claude Platform on AWS is operated by Anthropic. Amazon Bedrock is partner-operated, and it accounts for two of the three guides: Claude in Amazon Bedrock (`bedrock-mantle`) and Claude on Amazon Bedrock (`bedrock-runtime`). Those titles differ only in "in" versus "on", so the identifier in parentheses is the easier way to tell them apart.

The developer should first settle whether the ticket means Claude Platform on AWS or Amazon Bedrock, because feature availability varies by platform. If the answer is Bedrock, the next step is to pick between the `bedrock-mantle` and `bedrock-runtime` documentation.